**Swapping your terminal over to a live background session**

From inside a Claude Code conversation (v2.1.285 and later), you can send that conversation to the background and attach the same terminal to a background session that is still running. The conversation you leave shows up in agent view, which you reach with `←` on an empty prompt. The swap fails when your conversation can't be backgrounded, such as when session persistence is off or you are attached to a background session already, and you get instructions for opening or stopping the running session. The command for this swap is `/resume`.